**The 30-day threshold in Compose certificate renewal**

More than 30 days left on a Claude Enterprise MCP tunnel's server certificate makes a manual renewal log `not yet due for renewal; skipping`, whereas a completed renewal logs `certificate renewal completed successfully`. On Docker Compose, the run belongs on the first host only, not on added hosts, and it covers certificates issued by the setup component. From the install's deployment directory, the command is `renew-cert`:

```bash
docker compose run --rm -T setup renew-cert --output=dir:/data --renew-before=720h
```